**Worked example: sketching a report-writing agent on Claude Managed Agents**

A developer wants an agent that reads an uploaded data file and two GitHub repositories, then produces a report to download. Here is how the job maps onto Claude Managed Agents, following the minimal end-to-end path of agent -> environment -> session -> stream.

**Agent.** The developer creates the agent first. For tools there are two options to draw on, the built-in toolset and custom tool definitions. Later on, the agent can be changed with update, its versions can be viewed with list-versions, and it can be retired with archive. Together with create, these operations belong to the agent lifecycle.

**Environment.** This step comes second in the path, ahead of the session.

**Session.** The inputs now need a way in. File handling in Managed Agents covers upload, mount paths and session resources, which suits the data file. For the code, the developer uses the `github_repository` resource. Two repositories are no obstacle, since multi-repo mounting is supported, and token rotation is part of the same integration.

**Stream.** Streaming completes the minimal path.

**Collecting the result.** Session outputs can be listed and downloaded, which is how the developer retrieves the report.

Of the product's four core pieces (agents, sessions, environments and vaults), this sketch has used the first three. The fourth, the vault, is where credentials are held.